**Q: One of our users says her magic link didn't work, and another was stuck on a phone code. Can Claude Enterprise audit logs show me what happened?**

Yes, both flows are logged. For magic links, `user_requested_magic_link` records the request and `user_attempted_magic_link_verification` records the attempt to verify. Each carries `email_address`, where the link was sent, and `is_successful`, which tells you whether that step succeeded.

Phone codes have `user_sent_phone_code` and `user_verified_phone_code`, the second meaning that the user verified with the code that was sent. Their event info is `phone_number` and `channel`, which is SMS or Call. These two phone events don't list an `is_successful` field, unlike the magic link pair.